Worried that a second model would choke on another's reasoning, the author of an aquarium-care advisor wrote this Python step for every model change:

```python
content = [b for b in content if b["type"] != "thinking"]
```

The step buys nothing. The Claude API already leaves out `thinking` blocks that the current model cannot read. It also does damage: once the blocks are deleted, the reasoning is gone for good when the conversation returns to the model that wrote it. Rebuilding the history from what each model was shown has the same effect.

Removing blocks is an edit, so it is an ordinary prefix break, a failure of the check that the conversation before a block is unchanged. When the blocks came from the middle of the history, the pattern is named `predecessor_missing`. The fix is to stop stripping and send every model the thinking blocks intact.